Thin results are an expected possibility when a smaller or private company is researched with the S&P Global plugin's tear-sheet skill. The strategy-and-earnings query and the relationships-and-news query are the two that may come back sparse, whereas well-known companies yield rich results from all three starting queries. This gap is treated as acceptable, on the reasoning that Claude turns the material that does exist into useful framing for the qualitative content. That position, along with the view that three queries usually suffice, is taken in the Sales / Business Development tear sheet reference, `sales-bd.md`.